**How Include your connectors works at publish time**

**Include your connectors** might appear in the Claude Console's dialog box as you publish an OAuth app for signing in with Claude (beta). Test each connector first, then select up to 10 whose servers use the app's client ID. The Console sends them for review right after the app, and Anthropic can turn on the **Continue with Claude** dialog box as soon as it approves the app. Use the option only if you can show your sign-in button to everyone once the app's status is **Active**.